**Q: For a self-hosted Claude Managed Agents upgrade, my instinct is to shut the server down first so nothing new comes in, then clean up the sandboxes. Any problem with that?**

Yes, that order can lose data. Sandboxes have to be stopped while your server is still up. If the server goes down first, the sandboxes lose any memory store files that they haven't yet saved.

Stopping running work is also the point where your maintenance window begins. To keep new work out, stop your clients from sending messages and leave the server on. Let the running sessions finish, then stop the sandboxes. On Kubernetes, the servers are scaled down after that. On Docker Compose, the rest of the stack stays up, because the backup needs its database.